**Two things to send back when Claude stops mid-task**

Partway through a lengthy sandbox job, such as processing a batch of spreadsheets with the code execution tool, the Claude API may return before Claude has finished. Continuing requires a new request that contains the unmodified response and the ID from its `container` object. The response lets Claude pick up the turn. The ID keeps the work in the same sandbox, and omitting it starts a new container without the files written so far. The stop reason that marks this situation is `pause_turn`.